Before recommending any research tool to patrons, a county law librarian asks who stands behind it. A patron has mentioned a way to connect Claude to millions of U.S. court records, and the librarian wants to know who made it, who runs it, and whether that organization is a commercial vendor.

The tool is the CourtListener plugin for Claude, and its Claude marketplace listing answers all three questions. It is built and operated by Free Law Project, so the same organization both made the plugin and runs it. Free Law Project is a 501(c)(3) nonprofit, which the listing describes as "dedicated to making the law broadly accessible." CourtListener, the legal research platform to which the plugin connects Claude, is also Free Law Project's. In her note to patrons, the librarian can name Free Law Project as builder and operator and state its nonprofit status.